Past consultants buried the owner of a stage-lighting rental quote tool in choices, sometimes packing three of them into "question 1". He expects the same when he asks for help speeding up his Claude API calls.

The first reply of `/claude-api latency-optimize` limits this. Apart from the multiple-choice restriction questions, such as those on cost and quality, it carries either no decision or one. The count is per thing he has to decide, not per numbered item, so three choices under one number would count as three. That decision covers only what his request and his repository leave open; now and then it is which workload he means. It goes last, after the findings. Reading, fetching and profiling don't wait on it, because a default is stated and work starts. For a spend, that default is always "nothing billed".